**Q: I was designing our setup on the idea that Zoom generates a dedicated MCP endpoint for each customer. Is that how it works?**

Don't build on that assumption. The partner-built Zoom plugin for Claude, in Anthropic's `knowledge-work-plugins` repository, warns against it in its "APIs vs MCP Routing" guide. Among the client and transport constraints for Zoom's remote MCP server, the guide states: "Endpoint model is shared by instance/cluster; do not assume per-customer dedicated endpoint generation."

So, by the guide's account, Zoom MCP endpoints are shared at the instance or cluster level. A design that expects a unique endpoint to be generated for every customer conflicts with that model.